Holding one agent session to about $20 on Claude Managed Agents means giving it a cap of "2000", since the amount is expressed in cents ("500" equals $5). The cap applies to the session's list cost, and the session pauses with `stop_reason: budget_reached` once it arrives there or just beyond. A small overshoot is therefore possible, and the figure should not be read as exact to the cent. The control that enforces this hard stop is the session budget.